Saving and restoring Claude Code sessions without manual intervention can be done with hooks that run automatically in the background. The hooks named `SessionStart` and `PostToolUse` are the pair used for this by one Claude marketplace memory plugin, which sets them up on installation and then needs no action from the user. The plugin in question is Remember.